After a move to a new CI system, the pipeline of a climbing-gym chain halts on the storage step for a vendor's Claude-based class-booking bot. One variable was never copied over.

The Terraform file for a customer-held Amazon S3 bucket under Enterprise Frontier Safeguards (EFS) stops when `organization_id` or `user_profile_id` differs from an earlier apply, and nothing is changed. The check compares against `terraform_data.first_external_id`, which creates nothing in AWS and keeps the first apply's ids in the Terraform state. The error prints the kept value in this form:

```
anthropic-efs:<organization id>:<user profile ID>
```

The organization id follows the first colon, and any user profile ID follows the second. The chain reruns with those ids, leaving `user_profile_id` out if there is no second colon.

Adding `-replace=terraform_data.first_external_id` forces new ids, but it renames the IAM roles. Once "Test setup" (the Claude Console check) has passed, that cuts off Anthropic's access.